An enterprise can restrict supported connectors so that signing in to a service with an email address on one of its verified domains works only from the enterprise's own Claude accounts. Admins see this as "Restrict verified-domain connectors to your enterprise", and the Compliance API's effective organization settings report it as `connector_domain_guard_enabled`. Without a verified domain on the parent organization, the value cannot be true. An API key restricted to a single organization does not receive this setting, which describes the parent organization as a whole.